`enrichment.py` and `serialization.py` are two modules of the `merchant_agent` package, the shared core of the merchant agent in anthropics/commerce-agents. In `enrichment.py`, metric picks are resolved to session values, digest items are joined to records, the preview is built from the staged record, and partial payloads are handled while streaming. The job of `serialization.py` is tool-result payloads: the search header, the listing record with variant rows, pricing context and alerts.